To compile the Kubernetes dispatcher for Claude Managed Agents from source, start in the anthropic-cli repository and change into `sandboxes`, because the package path in the build command is relative to that directory. Running `go build -o bin/cma-dispatcher ./dispatcher/cmd/cma-dispatcher` produces the executable, and `go test ./...` runs the tests. The resulting binary in `bin/` is `cma-dispatcher`.